# Session metadata in the TypeScript Agent SDK

The TypeScript Agent SDK, published as `@anthropic-ai/claude-agent-sdk`, gives applications a way to discover conversations that have already taken place. The function for this is `listSessions()`:

```typescript
function listSessions(options?: ListSessionsOptions): Promise<SDKSessionInfo[]>;
```

It returns light metadata about past sessions, with one `SDKSessionInfo` object for each session. The whole `options` argument is optional. `options.dir` names the directory whose sessions should be listed, and leaving it out widens the result to sessions across all projects. `options.limit` caps how many sessions come back. Both are `undefined` by default.

Three properties of `SDKSessionInfo` are always present. `sessionId` is a string holding the session's unique identifier, a UUID. `summary` is the display title, which is a custom title, the most recent prompt, an auto-generated summary, or the first prompt. `lastModified` is a number giving the last modification time in milliseconds since epoch.

Other properties can be `undefined`, so code that reads them needs a fallback. Among them are these five:

| Property | Meaning |
| :- | :- |
| `firstPrompt` | The first meaningful user prompt in the session |
| `gitBranch` | The git branch at the end of the session |
| `cwd` | The session's working directory |
| `tag` | A tag that the user set, which `tagSession()` handles |
| `createdAt` | Creation time in milliseconds since epoch, taken from the first entry's timestamp |

Two details in that table are easy to misread. `gitBranch` describes where the session ended, which matters when the branch changed along the way. `createdAt` uses the same unit as `lastModified`, but only `lastModified` is guaranteed to have a value.